While debugging, Priya searches her agent's tool inputs for the exact sentence that a user typed and finds no match. The text that reached the tool is similar but phrased differently, and she suspects a bug in her pipeline.

The same rewording appears in the Claude Cookbook notebook "Multi-document agents" (March 2, 2024), a Python notebook that uses LlamaIndex with Claude Opus 5.5 (`claude-opus-5-5`). Each city has a `ReActAgent`, an agent that reasons and calls tools. It hands its tool an Action Input of the form `{'input': '...'}`, and it may reword the user's question when doing so. This call:

```python
response = query_engine.query("Who and when was Houston founded?")
```

produced these lines in the verbose trace:

```text
Action: vector_tool
Action Input: {'input': 'Who founded Houston and when was it founded?'}
```

Rewording does not always happen: "What is the population of Toronto?" was passed unchanged. Priya should read the Action Input line to see what the tool received.